**`Plugin <name> has a corrupt manifest file` and `has an invalid manifest file`**

Both Claude Code errors mean the plugin was fetched but its manifest, `.claude-plugin/plugin.json`, could not be read. The wording identifies the check that failed. `corrupt manifest file` comes with `JSON parse error:` and means the file isn't valid JSON. `invalid manifest file` comes with `Validation errors:` and means the file parses but fails the schema. A missing required field, for example, produces a line such as `name: Invalid input`.